The `terraform_data.first_external_id` check in the Enterprise Frontier Safeguards (EFS) Terraform setup file for Amazon S3 prints the kept external ID when it fails. In that value, the organization id follows the first colon, and the user profile ID, when present, follows the second. If the kept value is right, rerun with those ids, omitting `user_profile_id` when there is no second colon. For a deliberate change, pass the new values with `-var` and add `"-replace=terraform_data.first_external_id"`. Forcing it replaces the roles, so once "Test setup" has passed, Anthropic can no longer reach the bucket.